**Get Agent with curl on the Claude API**

Get Agent, the beta Managed Agents endpoint that retrieves one agent by ID, is called on the Claude API at `https://api.anthropic.com/v1/agents/$AGENT_ID`. The curl example sends three headers: a version, a beta value and a bearer token holding the API key.

```bash
curl https://api.anthropic.com/v1/agents/$AGENT_ID \
    -H 'anthropic-version: 2026-10-21' \
    -H 'anthropic-beta: managed-agents-2026-04-01' \
    -H "Authorization: Bearer $ANTHROPIC_API_KEY"
```

`$AGENT_ID` holds the ID of the agent to retrieve.